Without writing client code, a dairy cooperative's developer hopes to let an agent look up tanker pickup routes in an internal service. She has the Claude Console open and can't find where the private connection is chosen.

Her connection is an MCP tunnel on Claude Platform (research preview), which exposes private Model Context Protocol (MCP) servers to Claude Managed Agents. To find it:

1. Go to the Sessions page at `platform.claude.com/sessions` and create a session.
2. Pick **Create new agent**, which makes the MCP server list editable.
3. In **MCP servers**, click **MCP server** and open the dropdown menu.

Tunnels are listed first, ahead of the public connector catalog. Two conditions decide whether hers is shown there: it must be in the session's workspace, and it must have at least one active certificate.